Client-side compaction means the developer's code, not the Claude API, summarizes a long conversation. The instruction recommended for this with Claude Fable 5.1 begins by setting the output format and the goal:

```text
Summarize the transcript inside <summary></summary> tags. Include relevant information in the summary such that this conversation will be continued by a new context window without needing to redo work or be reprovided with relevant constraints or context.
```

The first sentence fixes the wrapper tags. The second defines success: the next context window repeats no work and needs no constraint or context supplied again. A list of six items to preserve follows.